To produce a signature that Zoom Meeting SDK Web accepts on v5.0.0 or later, a developer has to get both the algorithm and the format right. Signing is done with `jwt.sign(payload, secret, { algorithm: 'HS256' })`, since HS256 is mandatory. The value passed as `signature` then looks like `"appKey:sdkKey.eyJhbGc..."` instead of the bare `"eyJhbGc..."` used before 5.0. These are the claims of the Zoom plugin's troubleshooting guide in the anthropics/knowledge-work-plugins repository, which calls the added leading part the appKey prefix.